**Q: I'm new to this. If I connect Claude Desktop to Things, what can it use to pull up my projects, my tags, or recent items?**

With the Things (AppleScript) extension, a Claude Desktop Extension for the Things task manager, there are retrieval tools named for each of those. Projects are covered by `get_projects`, and recent items by `get_recent`. Tags have two tools, `get_tags` and `get_tagged_items`.

The extension's Claude marketplace listing also includes `get_areas` for areas and `get_todos` for to-dos. Together these six tools retrieve items from Things: `get_areas`, `get_todos`, `get_projects`, `get_tags`, `get_tagged_items` and `get_recent`. The extension reaches Things through AppleScript automation.